**Q: Am I right that once Claude builds a chart with the Flourish Connector, the publishing step is taken out of my hands?**

No. The Flourish Connector's listing in the Claude marketplace says the opposite: "You stay in control of the final polish and publishing in Flourish." The connector's part, as the listing describes it, is to choose a template, prepare the data, create the visualization in your Flourish account and give you an edit link. The last refinements to the chart and the act of publishing it remain with you, and both take place in Flourish.